The system prompt of the Claude for commerce shopping agent holds the rules needed on most turns, such as grounding, cart and checkout semantics, and presentation. Alongside it, five skills load on demand: search and discovery, purchase research, planning toward a goal, customer care, and memory and personalization. Claude for commerce is an open-source blueprint for commerce agents on Claude, and its shopping agent is the one customers use inside an app.